A prototype subtitle-editing assistant, built on the first-party Claude API, keeps a running list of character names and catchphrases for each TV series so that episode nine matches episode one. Production will run on Microsoft Foundry, and the developer has pencilled in a week to rebuild that recall by hand.

The rebuild is unnecessary as far as feature support goes. The prototype relies on Claude's memory tool, where Claude requests reads and writes on files under `/memories` and the application performs them. Microsoft Foundry offers this tool through the Messages API, with status Available for all models, which matches the support on the Claude API.

On Foundry the arrangement is still client-side. The developer decides where and how the series notes are stored, and the application returns each operation's result to Claude in a `tool_result` block.